An intern is asked to update next year's growth assumption in a large workbook and is afraid of overwriting a calculation by mistake. She needs a visual cue for which cells are typed in, which are computed, and which pull from another sheet.

In the default palette of the 3-statement-model skill (Anthropic's anthropics/financial-services repository), font color answers that question:

| Cell type | Font | Fill |
|---|---|---|
| Input cells (historicals, assumption drivers) | Blue `#0000FF` | Light grey `#F2F2F2` or white |
| Formula cells | Black | White |
| Cross-tab links | Green `#008000` | White |

A growth assumption is an input, so she should look for blue text on light grey or white. Green here is a font color for links between tabs; the skill keeps green out of cell fills. The palette is a default that yields to the user's instructions or the template's own scheme.